# Lab exercise: map sensitive roles to people in Claude Enterprise

**Aim.** Find out who receives sensitive custom roles through group membership, using the Admin API. The lab needs a Claude Enterprise (claude.ai) organization. User management is part of the same Admin API that Claude Console organizations use, and member and invite endpoints are shared, but group and custom-role endpoints are unavailable to Claude Console.

**Setup.** Use an Enterprise Admin API key with `read:members` for custom roles and `read:rbac_groups` for groups. The cleanup task also needs `write:rbac_groups`.

**Task 1: catalog the roles.** Run this Python SDK code and mark the IDs of roles that you consider sensitive.

```python
client = anthropic.Anthropic()

roles = client.beta.organization.rbac_roles.list(limit=20)

for role in roles:
    print(f"{role.id}: {role.display_name}")
```

**Task 2: tabulate the groups.** List the groups and write down `id`, `name` and `role_ids` for every one. Keep the rows that carry a role you marked.

**Task 3: compare rosters.** For each kept group, fetch all pages of `GET /v1/organizations/rbac_groups/{rbac_group_id}/members`. Check the emails against the roster in your identity provider.

**Task 4: clean up.** Send `DELETE /v1/organizations/rbac_groups/{rbac_group_id}/members/{user_id}` for each person who no longer belongs. When the group is a `scim` group, meaning that the identity provider provisioned it, take the person out in the identity provider instead.

**Discussion.** Suppose one role from Task 1 grants more than it should. Can your script narrow it? It cannot. The API reads custom roles and offers no write, even to a key holding `write:rbac_groups`. The change is made in claude.ai organization settings.